**Counting a Managed Agents session's tokens**

Token consumption in a beta Claude Managed Agents session is reported in four parts within the session usage snapshot, `BetaManagedAgentsSessionUsageSnapshot`. Tokens spent creating prompt cache entries, split by cache TTL (time to live), are found in `cache_creation`. The total read from prompt cache is `cache_read_input_tokens`. Summed over every turn, the input consumed appears as `input_tokens` and the output generated appears as `output_tokens`. Each of the four fields is optional.